# Code review: a certificate renewal script for a Docker Compose MCP tunnel

A pull request adds a script that renews the server certificate of a Claude Enterprise MCP tunnel. The team issues its own certificates and runs the tunnel with Docker Compose. The proposed write step, run from the deployment directory:

```bash
sudo mv /path/to/tls.key data/tls.key && sudo mv /path/to/tls.crt data/tls.crt
```

**Comment 1: replace `mv` with `cp`.** The tunnel's proxy doesn't see a file that `mv` or `install` replaced. Copy over the old files instead, with `/path/to` set to the directory holding the new pair:

```bash
sudo cp /path/to/tls.key data/tls.key && sudo cp /path/to/tls.crt data/tls.crt
```

Should the `mv` version already have run on an install whose log shows neither a reload nor a failure, create both containers again so that they start with the new files.

**Comment 2: check the files before writing them.** Among the pre-deployment checks are these two, run with OpenSSL 3:

```bash
openssl x509 -in tls.crt -noout -ext subjectAltName
[ "$(openssl x509 -in tls.crt -noout -pubkey)" = "$(openssl pkey -in tls.key -pubout)" ] && echo "key matches"
```

The first must show a `DNS:` entry for each route's hostname or the wildcard for the tunnel domain. The second must print `key matches` without prompting for a passphrase.

**Comment 3: verify the reload.** The script exits right after writing. It should read the `mcp-proxy` log on each install, where `TLS certificate reloaded` shows up within 2 minutes. A `reload cert failed` entry with no later reload tells you that the proxy is still serving the previous certificate and the files need correcting. When `cp` was used and the log records neither outcome, the proxy didn't see the files, so confirm that the script targeted the right install.